**One helper for two Claude products**

*We have a chat service on the Messages API and a worker on Managed Agents. I'd love a single `inject_rule()` function for changing Claude's instructions mid-run. Same payload for both?*

No, your helper needs two branches, because each product takes the instruction differently.

For the Messages API, append a message whose `role` is `"system"` to the `messages` array, at the point where the rule should start to apply:

```json
[
  {"role": "user", "content": "Summarize the next ticket."},
  {"role": "system", "content": "Keep summaries to two sentences."}
]
```

For Managed Agents, send a `system.message` event. It covers that turn and all later turns of the session. Both routes require a model that supports mid-conversation system messages, and the Messages API returns a 400 error if the message breaks its placement rules.